# Code review: a team's Claude Code setup notes

A pull request proposed these shell lines for a team that runs Claude Code on Sonnet 5:

```bash
# Our workflow relies on TodoWrite
export CLAUDE_CODE_ENABLE_TODO_TOOLS=1

# Skip skills: validation ignores bare .claude/skills directories
# claude plugin validate

# Print-mode jobs: discard stderr
# Agent teams: set "Default teammate model" in /config
```

**Todo tools: approved.** Claude Code 2.1.233 (August 14, 2026) withdrew TodoWrite, TaskCreate, TaskGet, TaskUpdate and TaskList on Opus 4.8, Sonnet 5, Fable 5, Mythos 5 and newer models. This export brings them back, and the team's model is on that list.

**Validation: the comment is wrong.** Version 2.1.233 made `claude plugin validate` check a bare `.claude/skills` directory. It reports SKILL.md files whose frontmatter fails to parse, so please restore the step.

**Discarding stderr: change requested.** That release also made print mode write a `[claude-code:unrecognized_model]` line to stderr when a request goes out for a model ID that Claude Code doesn't recognize. Throwing stderr away hides this diagnostic. If the ID is the intended one, map it with `modelOverrides`, which silences the line.

**Teammate model: remove the instruction.** Claude Code 2.1.234 (August 17, 2026) took "Default teammate model" out of `/config`. Teammates in an agent team began using the leader's model unless the spawn names one. The notes should tell people to name a model in the spawn whenever a teammate needs a different model from the leader.